**Q: Which Claude models can U.S. government security teams use for cyber defense on AWS, and where do they run?**

On November 30, 2026, Anthropic announced three: Claude Mythos 5.2, Claude Opus 5.5 and Claude Sonnet 5.5. Verified U.S. public sector security teams can use all three for cyber defense through Amazon Bedrock in the AWS GovCloud (US) region. Verification runs through Anthropic's Cyber Verification Program (CVP), to which account owners and admins apply on behalf of their security teams. For Mythos 5.2 there are additional eligibility requirements on top of CVP verification, and Anthropic says that not every applicant will qualify.